# Troubleshooting Claude Code's vim editor mode

These entries apply to interactive Claude Code sessions with vim-style editing enabled under `/config` → Editor mode.

**`Ctrl+V` doesn't start a column selection.**
Block-wise visual mode is not supported. Two kinds of selection exist: `v` selects character by character and `V` selects whole lines. After starting either one, extend it with motions and apply an operator straight to it. During a selection, `v` and `V` switch between the two kinds or leave visual mode.

**`d%` doesn't delete to the bracket.**
Check your version. `d%`, `c%` and `y%` delete, change, or yank (copy) from the cursor through the bracket that `%` jumps to, and all three require Claude Code v2.1.301 or later. The `%` motion, which jumps to the matching `()`, `[]` or `{}` bracket, has the same minimum version.

**I need to remove everything to the left of the cursor on this line.**
Use `d0` in NORMAL mode. It deletes back to the beginning of the line. `c0` changes that span and `y0` yanks it.

**One `Esc` doesn't dismiss a question from Claude.**
When Claude asks a question and you are typing your own answer in its `Other` row, vim mode takes two presses of `Esc` to cancel the question. If you want a single key press, bind another key to cancel the question.

**I pressed `Ctrl+C` and my draft vanished.**
With nothing running, the first `Ctrl+C` clears the prompt input, and a second press exits Claude Code. To recover the text right after clearing it, press `Up` once while the prompt is still empty. This recovery needs Claude Code v2.1.288 or later.